An older release of self-hosted Claude Managed Agents can fail agents built on 0.20.0 in three ways: it can't start their sessions, it refuses their sessions, or it drops their subagents. The first comes from a session advisor on the agent, which must be removed. The other two come from a `multiagent` type that has to become `coordinator`, or from a `multiagent` setting that should be deleted when the agent has no subagents. That type is `multiagent_20261001`. All of these edits happen before the redeploy, with 0.20.0 still running.